Postponing a step in an eval-driven search for lower Claude costs spoils or wastes the work done in the meantime. Cost figures gathered while prompt caching is broken, for instance, are not accurate. For that reason the levers are not tried in whatever order seems convenient; they follow a set sequence. The first item in that sequence is the caching health check, numbered Step 0.